The effort-dial check is a test applied in a Claude model × effort cost walk before a move to higher effort gets credit for any result. It compares realized thinking tokens before and after the step. A change means the dial is alive. No change means the dial is dead for that model family, so each higher-effort cell (the same model at a higher setting) is the same cell at a higher price, and the walk treats that model's row as exhausted.